AWS Support and your AWS account team are the support channels for Claude in Amazon Bedrock, which serves Claude through the Messages API on the `bedrock-mantle` endpoint. Either one can be contacted for help. The message should contain two pieces of information: your AWS account ID, and the `request-id` from any API responses that failed.